**Managing an MCP server without opening the session**

To reconnect an MCP server for a Claude Code background session, or to turn it on or off, you can stay in agent view, the research-preview screen started by `claude agents`. Select the row, open the peek panel with `Space`, and send `/mcp reconnect <server>`, `/mcp enable <server>` or `/mcp disable <server>`. If a row instead reads something like `open this session to manage MCP servers` after you sent `/mcp` or `/install-github-app`, attach with `Enter` and retype the command at the session's own prompt.